"no local has this name" is a refusal message from Claude Approvals, the check on GitHub pull requests that reports who still has to approve. It concerns a local, a name that a policy file defines. Define the local in the refused policy file or in a policy file above it. If the value is meant to be a login or a team, write it with no `@`. As with any refusal, the whole policy file stays unusable until this is fixed.